An engineer inherits a sermon-archive project that transcribes stored recordings through Zoom. Before she leaves it running for months, she wants a short list of the places where Zoom's interface might shift under her code.

The Scribe skill in the Zoom plugin for Claude provides that list as API surface drift watchpoints for Zoom Scribe, the file/storage transcription service under Zoom `AI Services`. It says to watch for changes in:

- storage providers beyond `S3`
- request field names in `config`
- webhook signature header conventions
- response summary/file schemas
- language / output-format support

She can map each item onto her project: where recordings are stored, how requests are built, how webhook signatures are read, how responses are parsed, and which languages and formats she requests. These are areas to monitor, not announced changes.